Halfway through a long planning session, a caterer tells a menu-costing assistant that the guest count was wrong. The app's developer handles such corrections by going back into the stored conversation and overwriting the number in the caterer's first message, so the history looks as though it had always been right.

On Claude Fable 5.2 (`claude-fable-5-2`), that rewrite has a side effect. The model's adaptive thinking is always on, and editing earlier turns of a conversation invalidates thinking blocks, the parts of a response that carry the model's thinking. Anthropic describes this behavior under the name preserved thinking.

The developer can avoid the edit by leaving past messages as they were and sending the corrected guest count as a new turn. If overwriting history stays in the design, the Preserved thinking page in the Claude Platform documentation is the place to read before shipping it.